To save troubleshooting details from a machine where Claude Desktop on third-party (3P) is failing, export them from the app on that same machine as a `.zip` file. The path starts in the **Help** menu, continues through **Troubleshooting**, and ends at **Generate Diagnostic Report**. From there, **Export to file** lets you pick the save location. An empty Claude window doesn't block the export, because in that case the menu item goes straight to the save dialog.